The beta header and scope in an MCP tunnel request show which Anthropic endpoint the code was written for. `mcp-tunnels-2026-05-19` paired with `org:manage_tunnels` belongs to the older Admin API path, `/v1/organizations/tunnels/{tunnel_id}`, known as Get Tunnel, now deprecated and set for removal after a migration window. `mcp-tunnels-2026-06-22` paired with a WIF token holding `workspace:manage_tunnels` belongs to its successor. Replacing the first pair with the second is part of moving an integration to `/v1/tunnels` on the Claude API.